**Q: New to this. The Windows profile grant in Anthropic Sandbox Runtime marked a path `unprotected`. Did the grant expose it?**

As a rule, no. In srt, `unprotected` marks an exclusion (a path meant to be denied to sandboxed commands) whose deny cannot be written and whose own access list lets the sandbox account read it. That account can open any path whose own access list admits it, whatever the directories above say, so the grant did not open the path and cannot close it. Its owner or an administrator can. The exception is an item with `protectedExclusion: true`, readable through an entry srt wrote. The session starts, and `SandboxManager.getWindowsProfileReadWarnings()` returns a `profile_exclusion_unprotected` warning naming the paths, which the srt README says to show.